Every Monday, the owner of a roadside service station wants a quick look back at the past week on her electric car chargers: how much energy went out, how much money came in, and how many sessions went wrong. Her chargers are managed through Monta, and she has the Monta plugin for Claude set up with credentials from Monta Hub. The command for her weekly check is:

```
/charges
```

It shows recent Monta charging sessions for a period, together with a summary of energy, revenue and failures, which are the three things she wants to see. It differs from the plugin's `/charger-report` command, which summarises sessions and kWh per charge point for a team and period. For a session-level view of last week with revenue included, she uses `/charges`.